**Q: My MCP server needs an LLM completion partway through its work. I planned on sampling, so what replaces it in the current spec?**

Nothing inside the protocol does. Sampling, the Model Context Protocol (MCP) client feature for requesting completions through the client, is deprecated as of protocol version `2026-07-28`, and MCP defines no replacement for requesting completions that way. New implementations should integrate directly with LLM provider APIs, so your server would call the provider's API itself when it needs a completion.

Elicitation remains available as a client primitive, but it has a different purpose: `elicitation/create` asks the user for additional information or confirmation of an action.